`/users/{userId}/tsp` is the Zoom Meetings API path for a user's TSP accounts, where GET lists them and POST adds one. Appending `{tspId}` addresses a single TSP account, which GET gets, PATCH updates and DELETE deletes. These five operations belong to the TSP tag in the Meetings reference of the Zoom plugin for Claude, stored in anthropics/knowledge-work-plugins.

```text
GET    /users/{userId}/tsp          userTSPs
POST   /users/{userId}/tsp          userTSPCreate
GET    /users/{userId}/tsp/{tspId}  userTSP
PATCH  /users/{userId}/tsp/{tspId}  userTSPUpdate
DELETE /users/{userId}/tsp/{tspId}  userTSPDelete
```